"The agent says my spreadsheet isn't there," writes a user of a fantasy-sports statistics tool. Its developer returned self-hosted Claude Managed Agents to a 0.16.x release on Docker Compose yesterday, and now resumed sessions show none of their earlier work. Freshly written files vanish as well once the sandbox shuts down.

Both symptoms share one cause. A session volume is the on-disk storage that holds a session's files, and releases 0.16.x and earlier don't mount those volumes. Earlier files are therefore absent from `/workspace`, and anything new survives only until the sandbox stops.

The spreadsheet hasn't been destroyed, because the volumes remain on disk and the developer can copy files out of them. This recovery is possible only on Docker Compose. For sessions that were archived, deleted or lost in a restore, the copying must happen before the next upgrade, which deletes their volumes.